**Decision guide: which limit did a Claude Tag credential request hit?**

When the Claude Tag API (beta, Claude Enterprise organizations only) rejects a new credential with `400` because of a limit, the error code separates two cases. One is about the Bundle, the Claude Tag object that holds the credentials. The other is about the size of a field in the request.

**If the code is `credential_limit_exceeded`,** the Bundle is full. Adding works until the Bundle holds 100 credentials, and that total includes credentials that people added, not only those your integration created. An integration that has added 70 can be refused if people have added 30. Shortening fields has no effect on this error.

**If there is no error code,** compare the request with the field limits, because going outside any of them produces a bare `400`. Start with the fields that all credential types share:

| Field | Allowed |
| --- | --- |
| `display_name` | Up to 255 characters |
| `allowed_hosts` | 1 to 100 entries |
| `path_prefixes` | Up to 8 entries, each at most 128 bytes |

Then check the `auth` object, which holds the secret. For a `basic` credential, `username` must be between 1 and 512 bytes and `password` can be at most 8,192 bytes.

Two details in these numbers catch people. Some limits have a floor, so an empty `allowed_hosts` list or an empty `username` is out of range just as an oversized one is. The units also differ: `display_name` is counted in characters, while path prefixes, usernames and passwords are counted in bytes.

Error handling should branch on both cases. A handler that only looks up error codes has nothing to match when a field limit is the cause.